Your own team can review flagged cases, and your own key can encrypt the data, even when that data stays in Anthropic-managed storage. The alternatives are review by a small, specialized team at Anthropic and an Anthropic-managed key. The setting is the default "Anthropic managed" option, where Claude's most capable models are checked by Anthropic-run automated safety monitoring, flagged cases are called Safety Cases, and the stored encrypted prompts, responses, and model reasoning are called Sealed Safety Data. Review and key on that option fall under Enterprise Data Controls.